**Base URL and custom headers have no effect on Bedrock**

For months, Rafael's shell profile has exported `ANTHROPIC_BASE_URL` and `ANTHROPIC_CUSTOM_HEADERS` for an internal test setup. After he sets `ANTHROPIC_BEDROCK_REGION` and starts using the `ant` CLI, the Claude Platform's official command-line tool, with Amazon Bedrock, his test server sees no traffic and his extra headers never show up.

Both results are expected. `ant` sends AWS credentials only to Bedrock, so it does not use the `--base-url` flag or the `ANTHROPIC_BASE_URL` variable for Bedrock requests. It also leaves `ANTHROPIC_CUSTOM_HEADERS` unapplied there.

Redirecting Bedrock traffic takes a Bedrock-specific setting: `--bedrock-base-url`, or the `ANTHROPIC_BEDROCK_BASE_URL` variable. That URL replaces both Bedrock addresses and is used exactly as written, so Rafael includes the `/anthropic` path if his `beta:bedrock:*` commands need it at that address.